"Ranked by reasoning lost" is the caption on the table of causes in a Claude API preserved-thinking migration report. A cause is an edit to already-sent content that invalidates later `thinking` blocks on a model such as Claude Mythos 5.1. The caption states the sort order, and the table has seven required columns:

```
Pattern | Site (file:line) | Traffic class | Deliberate? | Conversations affected | First-break turn | Reasoning lost (turns)
```

The last column, counted in turns, holds the quantity that the caption names.